**Q: How do I keep the TypeScript Agent SDK from loading settings off disk?**

Pass an empty array as the `settingSources` option. Simply leaving the option out won't do it, because an omitted or `undefined` value makes `query()` load user, project and local settings just as the Claude Code CLI does.

```typescript
import { query } from "@anthropic-ai/claude-agent-sdk";

const result = query({
  prompt: "Analyze this code",
  options: { settingSources: [] }
});
```

With `[]`, the SDK skips `~/.claude/settings.json`, `.claude/settings.json` and `.claude/settings.local.json`. Don't treat it as complete isolation, though: certain inputs fall outside what `settingSources` controls, and those are still read.